Claude Models on Google Cloud comes in two forms, Anthropic managed and Google managed, and both have classifier refusals available in the Messages API on one shared list of 12 models. The models are Claude Fable 5.2, Claude Mythos 5.2, Claude Fable 5.1, Claude Mythos 5.1, Claude Fable 5, Claude Mythos 5, Claude Opus 5.6, Claude Opus 5.5, Claude Opus 5, Claude Sonnet 5.6, Claude Sonnet 5.5 and Claude Haiku 5.5. A classifier refusal means that a safety check declined the request.